**Listing what the connection can do**

A technology lead at an advisory firm is writing an internal guide and wants the exact names of the actions that become available once Claude is linked to the firm's estate-planning records.

The Wealth.com plugin in the Claude marketplace provides nine tools:

```
find_client
get_clients
get_estate_risks
get_estate_snapshot
get_executive_summary
get_extraction_result
get_lookback_report
list_documents
upload_extract_document
```

For the guide, she can set these names beside the plugin's six key capabilities, which are client lookup, estate snapshots, risk analysis, executive summaries, Annual Tax Lookback reports and document intelligence. Her guide can also tell advisors how Wealth.com describes everyday use: they ask in plain language and get answers grounded in their clients' actual documents and estate data, within the firm's authenticated Wealth.com access.